`client.beta.user_profiles.update` in the Claude Python SDK removes an end customer's zero data retention (ZDR) eligibility mark when `efs_edc_20261119` is set to `None` (`null` in JSON). Pass the same beta that was used to set the mark:

```python
import anthropic

client = anthropic.Anthropic()

profile = client.beta.user_profiles.update(
    "uprof_011CZkZCu8hGbp5mYRQgUmz9",
    policy_attestations={"efs_edc_20261119": None},
    betas=["platform-efs-attestation-2026-11-05"],
)

print(profile.policy_attestations)
```

The response's `policy_attestations` no longer shows `efs_edc_20261119`. Stop sending the customer's requests with ZDR before this call, since removal doesn't do that. Keep the mark if the customer also has Enterprise Frontier Safeguards through you.